# Comparing `inMeeting`, `inWebinar` and `inMainClient` in the Zoom Apps SDK

A running context is the surface of the Zoom client in which a Zoom App is loaded. The partner-built Zoom plugin in Anthropic's knowledge-work-plugins repository describes three contexts that differ mainly in whether a live session surrounds the app.

**`inMeeting`** is the primary context and the most common one. The app shows up as a sidebar panel during a meeting and can use all meeting APIs, sharing, invitations, breakout rooms and recording. Both meeting data and user data can be read:

```javascript
const meeting = await zoomSdk.getMeetingContext();
console.log('Meeting ID:', meeting.meetingID);
console.log('Topic:', meeting.meetingTopic);

const user = await zoomSdk.getUserContext();
console.log('Name:', user.screenName);
console.log('Role:', user.role); // 'host' | 'coHost' | 'attendee'
```

**`inWebinar`** resembles `inMeeting` but serves webinars, and initially only the host and panelists have it. Its set of roles differs in one value: `getUserContext()` reports `'host'`, `'panelist'` or `'attendee'`, with `'panelist'` listed where a meeting lists `'coHost'`. The plugin's sample code checks `user.role === 'attendee'` and marks that branch for limited functionality.

**`inMainClient`** places the app in the main Zoom window, outside any meeting, where it is used for dashboards, settings and pre-meeting setup. Its key limitation is the absence of meeting context, participants and sharing, so a call to `getMeetingContext()` will fail. `getUserContext()` still works there, and `connect()` remains usable for syncing with a meeting instance later.

The first and third of these can coexist. One Zoom App may run two instances at the same time: the main client instance, which is always available, and the meeting instance, which is created when the user opens the app in a meeting.